**Driving Claude Code from a program**

In June 2025, Farah wanted her internal release tool to use Claude Code from application code. She had been launching the command-line program from a script and parsing what it printed.

Claude Code 1.0.23, released on June 16, 2025, shipped two SDKs (software development kits) for this purpose. TypeScript developers got started by importing `@anthropic-ai/claude-code`. Python developers such as Farah installed the Python SDK with:

```
pip install claude-code-sdk
```

One field name needed care. Version 1.0.22 (June 12, 2025) had renamed the SDK field `total_cost` to `total_cost_usd`, four days before the two SDKs were released. Farah's cost-tracking code therefore had to read `total_cost_usd`, and any snippet that still used `total_cost` carried the old name.